An instructor who built a teaching notebook has written a whole paragraph summarizing it and wonders how much of it belongs in the listing for the Claude Cookbooks repository (anthropics/claude-cookbooks). The `add-registry` command, which adds notebooks to `registry.yaml`, asks for much less.

For the `title`, the command tells Claude to extract the notebook's first heading or to create a concise, descriptive title, and it points to existing entries as examples. For the `description`, Claude writes a brief summary of 1-2 sentences, about 15-20 words long, focused on what the user will learn or build. The template entry shows the two fields this way:

```yaml
- title: Example Notebook Title
  description: Brief description of what this notebook covers and teaches users.
```

The instructor's paragraph would therefore shrink to a sentence or two. A clear first heading in her notebook can serve directly as the title.